The edit-form skill in Form Creator, a Claude marketplace plugin for Jotform, changes a form that already exists. Its description gives examples: adding, removing or rewording questions and fields, or changing the form's conditions, design, settings or notifications. The skill can also make such changes from an uploaded file.